Being unavailable when a decision comes up doesn't halt the whole job in the Claude Duet research preview. The other parts of the task get completed, and the pending request returns to you at a later point. The steps meant to wait for your go-ahead are deletions, document signatures, payments, and outgoing messages. By design, Claude Duet shows what it intends to do in each of those cases and holds until you approve.